An insurance-claims helper looks up policies, photos and repair quotes through tools, and a single claim can run for dozens of turns. Its developers relied on the tool runner, the SDK helper that loops through tool calls, to shorten the history by sending its own extra summary request.

That client-side compaction is removed from the tool runner in the TypeScript and Ruby SDK versions that use Claude API version `2026-10-21`. The replacement is server-side compaction, which summarizes the conversation inside the API, so the client makes no additional request. To use it, pass the `compact-2026-01-12` beta in `betas` and add a `compact_20260112` edit to `context_management` when creating the runner with `client.beta.messages.toolRunner` (TypeScript) or `client.beta.messages.tool_runner` (Ruby). The trigger threshold must be at least 50,000 tokens.